**`client.beta.sessions.events.stream` and the kickoff message**

`client.beta.sessions.events.stream` opens the event stream of a Claude Managed Agents session in the Python SDK and is used as a context manager. The Claude Cookbook's pattern for starting a run opens that stream first, sends the kickoff inside the `with` block, and then iterates over `stream`. The kickoff is the first message to the agent, a `user.message` event whose `content` holds a text block.

```python
kickoff = {"type": "user.message", "content": [{"type": "text", "text": "..."}]}

with client.beta.sessions.events.stream(session_id=session.id) as stream:
    client.beta.sessions.events.send(session_id=session.id, events=[kickoff])
    for ev in stream:
        print(ev.type)
```